**Q: When a Python tool in my Claude API app throws an error, that text is only for me, isn't it? I figured the wording doesn't matter because Claude never reads it.**

Claude can see the error messages from a tool function (a Python function that Claude calls for extra information), and it might retry the call with corrected parameters. For that reason, the messages should be meaningful.

Take a weather tool that needs a location. If the function raises a clear error like "Location cannot be empty", Claude might try calling it again with a proper location value. A retry is possible, not guaranteed. Write each message so that it identifies the parameter and the problem with it.